**Real-Time Meeting Media with RTMS in the Zoom Plugin**

The Zoom plugin, a partner-built Claude plugin in the GitHub repository anthropics/knowledge-work-plugins, includes a guide titled "Retrieve Meeting Details and Subscribe to Events". Its fourth pattern, REST API + RTMS, covers bots that receive live media and events from one specific meeting. RTMS is the channel that delivers this media over a WebSocket. The guide recommends the pattern for AI transcription, translation and sentiment analysis, for meeting recording bots, for real-time processing of audio and video streams, and for compliance monitoring. It chains two of the plugin's skills in order: `zoom-rest-api` → `rtms`.

Work divides into a setup phase and a runtime phase. Setup has two tasks: a webhook subscription is configured for the `meeting.rtms_started` event, and the bot infrastructure is deployed.

At runtime the application moves through four steps. It first calls `GET /meetings/{meetingId}` for the meeting's details. It then waits for the `meeting.rtms_started` webhook. Once that arrives, it connects to the RTMS WebSocket and subscribes to media such as audio, video, transcript and chat. Finally it receives audio chunks, video frames and transcripts, along with events such as participants joining or leaving and speaking status.

The guide stresses that RTMS events are different from webhooks. All six that it lists arrive over the RTMS WebSocket. `participant_joined` and `participant_left` fire in real time as a user enters or exits, and `active_speaker_change` carries information about the current speaker. The remaining three carry media: `audio` is a raw PCM audio stream, `video` is raw video frames, and `transcript` is live transcription.